`getMonthlyStats` is an example function in the usage-reporting guide of the partner-built Zoom plugin for Claude. It fetches Zoom's daily usage report through `getDailyUsage` and sums `meetings`, `meeting_minutes` and `participants` across the `dates` entries. Average meeting duration is `total_meeting_minutes / total_meetings`, or 0 when there are no dates. The peak day is the entry with the most meetings.

```javascript
async function getMonthlyStats(year, month) {
  const daily = await getDailyUsage(year, month);
  
  return {
    totalMeetings: daily.dates.reduce((sum, d) => sum + d.meetings, 0),
    totalMinutes: daily.dates.reduce((sum, d) => sum + d.meeting_minutes, 0),
    totalParticipants: daily.dates.reduce((sum, d) => sum + d.participants, 0),
    averageMeetingDuration: daily.dates.length > 0 
      ? daily.total_meeting_minutes / daily.total_meetings 
      : 0,
    peakDay: daily.dates.reduce((max, d) => 
      d.meetings > max.meetings ? d : max, { meetings: 0 }
    )
  };
}
```